**Adding credentials to agent requests from outside the sandbox**

So that credentials stay away from the sandbox in which an agent's code executes, Anthropic has a proxy located outside it attach the credential to a request. This covers MCP tools and supported API calls. The feature designed for this purpose in Claude Managed Agents is the vault. In the self-hosted version, a private beta as of November 2026, a customer's own secrets manager is an additional place to hold credentials.